# Three configuration mistakes with web fetch in Managed Agents

A team that builds a product-help agent on Managed Agents wants Claude's web fetch tool, which retrieves webpages and PDFs, to read only its help site. These are the assumptions to correct before the agent ships.

**Mistake 1: assuming that web fetch is off until requested.** That describes the Messages API, where a developer adds a `web_fetch` tool to the request's `tools` and puts settings such as `max_uses`, domain lists, `citations` and `max_content_tokens` on it. Managed Agents works the other way. Web fetch belongs to the agent toolset, and adding the toolset leaves it on by default. An agent with the toolset can therefore fetch even if nobody configured the tool.

**Mistake 2: writing a path into the domain list.** The team lists `example.com/help` to confine the agent to one part of the site. Domain lists in Managed Agents take no paths, so the entry has to be a domain, such as `example.com`. The list goes on the toolset's `web_fetch` entry.

**Mistake 3: treating the domain list as a size limit.** A domain list controls where the agent fetches, and an allowed domain can still host a very long document. The parameter that guards against inadvertently fetching large content, and the excessive token consumption that follows, is `max_content_tokens`. It sits on the same `web_fetch` entry of the toolset, and the Messages API accepts it on the `web_fetch` tool as well. The team should pick the number from what the agent needs to read and from its budget.